**New spans and trace headers after a Java SDK upgrade**

An app that registers a global tracer provider may find extra spans in its exported traces after upgrading the Anthropic Java SDK, and its requests carry trace context headers taken from the global propagator. Two switches turn the behavior off. For a client created with `fromEnv()`, set the environment variable:

```
ANTHROPIC_OPEN_TELEMETRY=false
```

The other switch is a call on the client builder:

```java
.openTelemetry(false)
```

The cause is the native OpenTelemetry tracing support that version 2.72.0 introduced on 2026-10-14.